A $50M deal may review smaller contracts than a $1B deal, so the thresholds in a legal team's house setup may not fit every transaction. For that reason, per-deal setup in the corporate-legal plugin of Anthropic's claude-for-legal repository has Claude ask whether any thresholds differ for the deal at hand. The question belongs to the `--new-deal` interview of the cold-start-interview skill, which uses the $50M and $1B comparison as its illustration.